**Q: We have staff in nCino Mortgage who are set up as team members. I believe nCino Mortgage Admin MCP gives them their own set of tools, separate from the loan officer ones. Have I got that right?**

You have. The Claude marketplace listing for nCino Mortgage Admin MCP shows tools named specifically for team members, alongside the ones for loan officers. They include:

```
ncino_mortgage_create_team_member
ncino_mortgage_get_team_member
ncino_mortgage_change_team_member_org
ncino_mortgage_disable_team_member
ncino_mortgage_enable_team_member
```

The verbs in those names are create, get, change (applied to the team member's org), disable and enable. The same five verbs appear among the plugin's loan officer tools, as in `ncino_mortgage_change_loan_officer_org`.